**Confirming framework support for the Zoom React Native wrapper**

Which React Native versions are compatible with the Zoom Meeting SDK wrapper, and what the state of Expo support is, are questions to ask again as the wrapper and native SDKs change. The first is called the React Native framework compatibility window and the second the Expo support status. Advice to reconfirm both closes the list of recommendations in "Version Drift Guidance", a troubleshooting document of the partner-built Zoom plugin for Claude in Anthropic's knowledge-work-plugins GitHub repository.